**Consistent fallback behavior across Claude products**

Someone who uses Claude Opus 5, Opus 5.5, or Opus 5.6 in Claude Code and later in Claude Mobile can expect fallbacks to be handled alike in both. The same holds in Claude Science, Claude Tag, Claude for Microsoft 365, Claude Design, Claude Cowork, Claude Desktop, and Claude on the web. Only the Claude API follows different rules, because fallbacks there are not on by default. The shared behavior, in which a less capable model answers a request that the safeguards flagged, is called automatic model switching.